An identity engineer at a state agency is helping three departments, each with its own organization in one Claude for Government tenant. She has been looking in each organization's admin portal for somewhere to enter the directory connection details and to decide which department a new hire lands in.

Neither setting lives on an organization's **Group mappings** page. The SCIM connection, meaning the base URL and secret token for automatic directory provisioning, is set up once for the whole tenant under **SCIM provisioning** on the tenant portal's **Identity and access** page. Routing directory groups to organizations is handled under **Provisioning rules** on that same page. The Group mappings page has a narrower job: organization owners use it to map synced groups to seat tiers and roles for their own members.